**Telling several Claude Code sessions apart by color**

*I keep four Claude Code terminals open and they all look alike. Can I tint them somehow?*

Set a prompt bar color in each with `/color`. It applies to the current session and accepts `red`, `blue`, `green`, `yellow`, `purple`, `orange`, `pink`, or `cyan`.

```
/color green
/color default
/color
```

The first line picks green, the second resets the color, and the third, with no argument, chooses a random one. The command is also available in non-interactive mode (`-p`). When Remote Control is connected, the color syncs to claude.ai/code.